**Runbook: an unfinished tool call, terminal by terminal**

Use this runbook when an agent on the development Docker Compose stack of self-hosted Claude Managed Agents answers in chat but a tool call never completes. Terminal A is the one reserved for `docker compose` and `docker`. Terminal B has `ant` pointed at your server and holds the waiting session's ID in `SESSION_ID`. Workers are the processes that run sessions' sandbox containers. Either none of them is polling the environment, or all 10 are occupied.

**1. Terminal A: are the workers alive?**

```bash
docker compose logs sandbox
```

An exit message that mentions `CMA_DOCKER_SOCKET` means the worker couldn't reach the Docker daemon's socket. Put your daemon's socket path in that variable in `.env`, then run `docker compose up -d` in terminal A.

**2. Terminal A: are they all busy?**

```bash
docker ps --filter label=cma-server.sandbox
```

Ten containers mean that the pool is full.

**3. Terminal A: which sessions own the containers?**

```bash
docker ps --filter label=cma-server.sandbox --format '{{.Label "cma-server.session"}}'
```

Don't look for your waiting session here. It has no container yet, so the output omits it.

**4. Terminal B: archive what you don't use.** Press Ctrl+C to leave the chat, which keeps the session running. For every unneeded ID from step 3, run:

```bash
ant beta:sessions archive --session-id <session-id>
```

**5. Terminal B: return to the chat.**

```bash
ant beta:sessions connect "$SESSION_ID"
```

The tool call finishes once a worker takes the session.